**Where is the code execution tool available?**

*We call Claude directly today but may go through a cloud provider later. Is the sandboxed code tool tied to particular models or to Anthropic's own API?*

The code execution tool, which lets Claude run Bash commands and work with files in a sandboxed container, is available on every model through the Messages API on four platforms:

- Claude API
- Claude Platform on AWS
- Claude Models on Google Cloud (Anthropic managed)
- Microsoft Foundry (hosted on Anthropic)

Its status is stable on all four. One model differs in features: Claude Haiku 4.5 lacks programmatic tool calling and REPL state persistence, so the newer tool versions behave like `code_execution_20250825` on it.